A museum's developer has an agent draft exhibition guides that must satisfy a long list of criteria. The revise-and-grade cycle keeps stopping after three rounds with some criteria unmet, and he considers asking for fifty rounds.

The limit he is meeting is `max_iterations` on the `user.define_outcome` event in Claude Managed Agents (beta). That event defines an outcome, a task that the harness iterates on, grades against a rubric and revises. The field is an optional integer. Left out, it defaults to 3, which explains the three rounds. Its maximum is 20, so fifty is out of range.

```python
{
    "type": "user.define_outcome",
    "description": "Write the visitor guide for the ceramics exhibition",
    "rubric": {"type": "text", "content": RUBRIC_MD},
    "max_iterations": 8,
}
```

The value caps the loop, which ends sooner if the guide meets the rubric or is interrupted.